**Q: During setup, privacy-legal asked where I'm practicing. What are the options, and what is that answer used for?**

The `cold-start-interview` skill of the privacy-legal plugin, from Anthropic's claude-for-legal repository, offers five practice settings: solo/small firm (no hierarchy), midsize/large firm, in-house, government/legal aid/clinic, or a practice that fits none of these. Your choice feeds the escalation matrix, the routing of who an issue goes up to, which every skill in the plugin uses. It also reshapes some of the questions about authority over DPAs (data processing agreements). The skill tells Claude to record the answer in the practice profile, the plugin's configuration file, as `**Practice setting:**` in the `## Who we are` section.